**I always thought two separately built Ruby objects are unequal unless they're literally the same instance. So `==` on two Claude API responses from the `anthropic` gem is always false, right?**

That isn't how this SDK behaves. Parameter and response objects in the Anthropic Ruby SDK use structural equivalence, meaning that `==` looks at the values the objects hold and not at object identity. If two API calls come back with the same values, `==` on their responses returns true. The behavior is inherited from `Anthropic::Internal::Type::BaseModel`, so parameter objects follow it too:

```ruby
a = Anthropic::MessageParam.new(role: "user", content: "Hello, Claude")
b = Anthropic::MessageParam.new(role: "user", content: "Hello, Claude")

a == b # true
```

The condition matters: the result is true when the values match, not merely because the same method was called twice.